**Preventing a sign-in failure before the Owner clicks Add**

Sign-in to a tunneled MCP server can fail over one missing hostname. The situation arises on a Claude Enterprise MCP tunnel where the OAuth authorization server has a route and split metadata is in use. The hostname in question belongs to the authorization server's route, and the new MCP server has to list it. Correct any omission ahead of creating the connector. The place to look is the `authorization_servers` field of the MCP server's `/.well-known/oauth-protected-resource` document.